On a language-tutoring app, every learner's "confirmed email" badge disappears after the app renews their session. The code reads the renewed token, finds no verification flag, and concludes that the address is unconfirmed.

That conclusion doesn't follow. The app uses signing in with Claude, which is in beta, and the token in question is an ID token from a refresh. When the refresh's scopes include `email`, that ID token carries the account's current email address. It never has the `email_verified` claim, so the gap shows nothing about whether the address is verified or unverified.

Absence means something different at sign-in, where an app treats a missing `email_verified` as unverified. After a refresh, the tutoring app should compare the address with the one it stored at sign-in: the same address keeps its earlier status, and a different address counts as unverified.